A warehouse picking assistant receives a morning feed of short notices, one per aisle, about relocated stock. The developer wants to pass them to a live agent as separate entries and needs to know how many fit in one update and what form they take.

Claude Managed Agents (beta) delivers system-level context to a session through the `system.message` event, on models that support it. The event has a `type` and a `content` list (`Content` in C# and Go), and each item is a text item. The list accepts 1 to 1,000 items, so an empty feed should not be sent, and a single event cannot hold more than 1,000 notices. In the Python SDK:

```python
client.beta.sessions.events.send(
    session.id,
    events=[
        {
            "type": "system.message",
            "content": [
                {"type": "text", "text": "Aisle 4: batteries moved to aisle 9."},
                {"type": "text", "text": "Aisle 12: closed until noon."},
            ],
        },
    ],
)
```